**`<my_code>` and `<docs>` tags in a debugging prompt**

`<my_code>` and `<docs>` are custom XML tags that split a debugging prompt for Claude into two parts. The first holds the buggy code, and the second holds documentation. With Python code, the result looks like this:

```
<my_code>
from datavortex import Pipeline, DataSource

def process_data(input_file, output_file):
    pipeline = Pipeline()
    source = DataSource.from_csv(input_file)
</my_code>

<docs>
# Creating a data source from data vortex
csv_source = DataSource.from_csv("data.csv")
</docs>
```

Claude can now easily identify what needs debugging and what is there as reference material. When code and documentation run together without such boundaries, Claude has to guess which part is which.